The code execution tool in the Anthropic API is a server-based tool, meaning the developer does not provide an implementation for it. Adding the tool's predefined schema to a request is enough to let Claude optionally execute Python code. That code runs in an isolated Docker container. The container has no network access, so code running in it cannot make external API calls.